`contract_spend_limit_reached` and `enforced_spend_limit_reached` are spend-related error codes of the Claude Messages API (`POST /v1/messages`), and both arrive with HTTP status 429. `contract_spend_limit_reached` says that the organization has reached the spend limit of its contract. `enforced_spend_limit_reached` says that the organization has crossed the monthly API usage threshold of its API tier. Each is read from `error.details.error_code` in the response body.